The ad-manager skill in Anthropic's Small Business plugin warns against judging a campaign that runs with no conversion event, meaning it was never set up to report results. Grading it on clicks yields "a confident verdict about nothing," and budget then moves on that basis. The skill's "good" example gives no verdict, remarks that the cheapest clicks usually mean the cheapest attention, and recommends first adding a conversion event, then giving the campaign 30 days.